**What shape does an instruction to a Claude Managed Agents session take in Python? Can I hand over a bare string?**

The instruction is wrapped in an event. Call `client.beta.sessions.events.send()` with the session ID as the first argument and an `events` list. An instruction event has `"type": "user.message"` and a `content` list of blocks, and your string goes in the `text` field of a text block:

```python
client.beta.sessions.events.send(
    session.id,
    events=[
        {
            "type": "user.message",
            "content": [
                {"type": "text", "text": "Commit your fix to a new branch and push it."},
            ],
        },
    ],
)
```

There are two lists to keep straight: `events` at the outer level, and `content` inside each event. An instruction like this one relies on the GitHub MCP server, which lets the agent branch, commit and push. Managed Agents is in beta.